Paolo wrote a chat alert that should fire when someone uploads a Microsoft Purview-labeled document to Claude. It also fires for plain files with no label, because his rule checks only whether `type` equals `found`.

In the Claude Compliance API feed (`GET /v1/compliance/activities`), `purview_sensitivity_labels` on `claude_file_uploaded` can be `found` without the file having a label. A rule looking for labeled files must test the entries of `labels`, not only `type`. Only `found` with an empty `labels` means the file had no label.

```python
p = activity.get("purview_sensitivity_labels")
if p and p.get("type") == "found":
    if p.get("labels") == []:
        result = "no label"
    else:
        result = "test each entry of labels"
else:
    result = "cannot conclude unlabeled"
```

This Python sketch never treats another `type` as proof of an unlabeled file. A `type` that Paolo does not recognize should be treated as an answer that is not known.